**What does `--no-agent-proxy-session-tokens` do on a Claude Code self-hosted runner?**

*I spotted this flag while setting up our self-hosted Agent Proxy. What changes if I turn it on?*

The runner registers directly. As a result, the runner and its sessions hold tokens that also work without the self-hosted Agent Proxy, the proxy you point runners at with `--agent-proxy-url`. The option is off by default. Turn it on by passing `--no-agent-proxy-session-tokens`, or by setting the environment variable to `1`:

```bash
SELF_HOSTED_RUNNER_NO_AGENT_PROXY_SESSION_TOKENS=1
```

Before enabling it, decide whether tokens that remain usable without the proxy are acceptable for your deployment. The runner is the process that executes Claude Code cloud sessions on your hosts in a self-hosted environment, in public beta on Team and Enterprise plans.